**Worked Example: One Sermon Through Pulpit AI**

This example follows a single Sunday sermon through Pulpit AI, a tool that helps pastors and church teams communicate with and reach their congregation and local community. Pulpit AI is made by a small company in North America and is built on the Claude Platform. The features below are the ones described in Anthropic's case study of the company.

**The input.** A pastor preaches on Sunday and uploads the sermon to Pulpit AI. From that one upload, the tool quickly returns 20+ pieces of content.

**Short video.** The video clip selection feature has Claude analyze the sermon transcript, which is the written record of what the pastor said. Claude identifies impactful moments, and these become video clips with appropriate titles and categories.

**Written material.** Multi-format content means that the same sermon is recast in several forms. The pastor's message can be transformed into:

- devotionals
- social media posts
- e-books
- discipleship materials

**Notes for the preacher.** A third feature turns attention back to the sermon itself. The pastor can get AI-powered feedback from Pulpit AI, which uses Claude for it. That feedback can include suggestions for a clearer introduction or ideas for the future.

**The result.** Clips and multi-format pieces give the church material to share, while the feedback gives the pastor something to use in improving sermons. All of it derives from a sermon that the pastor had already prepared.